**I'm new to Mac administration and found a `.mobileconfig` file among Claude Code's MDM examples. What is it for, and do I need to edit it before using it?**

The file `macos/com.anthropic.claudecode.mobileconfig`, in `examples/mdm` of the anthropics/claude-code repository, is a full configuration profile that carries Claude Code managed settings. It is meant for local testing, or for mobile device management (MDM) tools that take a complete profile. It does need editing: the `PayloadUUID` and `PayloadOrganization` values are placeholders, and you should replace them with your own. To generate a UUID (a unique identifier), run:

```bash
uuidgen
```

The profile is community-maintained and may be unsupported or incorrect, and its correctness in your deployment is your responsibility.